"Building effective human-agent teams (beta)" is a course offered on Claude Academy. Its title carries a beta label, so the course is presented as a beta offering. It appears among the Academy's courses, and its subject is teams in which people and AI agents work together, with lessons followed by a quiz and a completion badge.